Some machines on a team building a Claude-powered real-estate listing writer have the full eval viewer and some do not, and their shared notes keep two separate report commands. A three-line shell pattern from the Claude API skill covers both cases:

```bash
R="<base directory>/shared/evals/report"
B="$R/build-report.mjs"; [ -f "$B" ] || B="$R/build-report-lite.mjs"
node "$B" .claude/hillclimb/<flow>/
```

`<base directory>` is the "Base directory for this skill" shown when the skill loaded. The second line selects the full builder if it exists there and falls back to the lite builder otherwise. The last argument is the flow directory holding the eval's results, and it is relative to the team's project, while the scripts are relative to the skill. For that reason the base directory is spelled out in full instead of reached with `cd`. `bun` can replace `node` if it is the one on PATH.